**Reviewer's checklist for errors and traits in the `anthropic` Rust crate**

This list applies the rules in CLAUDE.md of anthropics/anthropic-sdk-rust, Anthropic's Rust SDK for the Claude API, to a pull request that touches a public error type or a trait that callers implement.

Shape of the change:

- Confirm that no information is readable only through an `Unknown` or `Other` arm. A value, variant or error code that later gets a name silently stops matching that arm.
- Check that new error information is a new method, or a new field on the error's variant. Splitting an existing kind or variant is never allowed.
- Look for a default body, safe to fall back on, on any method added to a caller-implemented trait. Wrappers that already exist do not forward new methods.
- Make sure a new transport capability goes through `send`.

Docs of each public item:

- Read them as if in an editor's hover, where nothing else is shown. They must stand alone.
- Expect a product term to be named or linked on first use, as in "message batch" and not "the batch".
- Ask for the noun again wherever a pronoun has two possible meanings.
- Look for one sentence per case, and for bullets when there are three or more conditions.
- Verify that each rule says what fails and what to do instead.

Word choice:

- *Rejects* is what the API does to a request, and a *refusal* comes from the model.
- *Reply* means the model's message, and *response* means the answer to an HTTP request.
- *Attempts* are all covered by one *call*.
- A field is described as *missing* or as one that *has the wrong type*.